# Five anti-patterns in Resumable Messages clients

Resumable Messages (beta on Claude Platform, header `resumption-2026-10-08`) lets a paused Claude response be continued by another request. Each habit below looks reasonable and breaks a rule of the feature.

**1. Echoing the fragment.** A client appends the `incomplete_text` or `incomplete_tool_use` item to `messages` so that the model "remembers" it. Items of `incomplete_content` are informational, can be ignored on resume, and don't belong in `messages`. The same holds for `incomplete_thinking`, `incomplete_connector_text`, `incomplete_server_tool_use`, `incomplete_mcp_tool_use` and any type added later.

**2. Reading an empty list as a clean break.** At `max_tokens` or the server timeout, an empty `incomplete_content` can mean that the response stopped between blocks. It can equally mean that it stopped within a `redacted_thinking` block, which has no `incomplete_` counterpart.

**3. Assuming that every limit stop has a token.** A response can stop at `max_tokens`, `server_timeout` or `pause_turn` while `stop_details.resumption` has a type such as `unavailable`. A tokenless response needs its `stop_reason` checked: a value such as `end_turn` finishes the turn, and `model_context_window_exceeded` is a further value to look for.

**4. Printing every delta.** In a stream, `content_block_delta` has a `replayed` flag that is `true` for output the paused response already returned and `false` for fresh output. A display that ignores the flag shows the same words twice. It should skip replayed output that it has already shown.

**5. One block table per turn.** The `index` of a block has meaning only within its own response, since each response counts from 0. Assemble the blocks of each response apart from the others, and feed that assembly all deltas, the replayed ones too.